**Unlinking a customer in Linked billing**

Unlinking is the action that ends a connection in Linked billing, part of Claude Platform OAuth (beta). A connection is the record that ties a customer's Claude organization to a user profile in your organization. Once you unlink, new requests that bill that customer stop. They stay stopped until the customer gives a new approval and your app exchanges the code from that approval.